A researcher who has validated a vulnerability in Claude Code and wants to report it is asked to use this submission form: https://hackerone.com/4f1f16ba-10d3-4d09-9ecc-c721aad90f24/embedded_submissions/new. The form is hosted on HackerOne, where Anthropic says its security program is managed. This reporting route comes from the "Reporting Security Issues" part of SECURITY.md, the security policy kept in the anthropics/claude-code repository on GitHub.